The Benchling connector, once connected, opens three kinds of material to Claude: the user's electronic lab notebooks, experimental protocols, and study data. Access begins after the user connects it from Customize → Connectors and signs in with a Benchling account. Claude draws on this material for tasks like summarizing study designs or comparing two preclinical studies held in the Benchling workspace.